`litigation-legal:brief-section-drafter` is listed as a related skill by `/claim-chart` in the `litigation-legal` plugin of Anthropic's claude-for-legal repository. The link exists because the fact section of an MSJ brief is often built directly off the supported rows of an element chart, meaning the rows in the `supported` state of a civil chart.